A clinical registry collects standardized data on patients who share a common diagnosis, procedure or condition. Hospitals submit to registries for three purposes: to benchmark outcomes, to identify gaps in care and to drive quality improvement. Anthropic's April 8, 2026 article on Carta Healthcare, a clinical data management company, adds the limiting condition that registries are only as valuable as the data that feeds them.